**`PDFDocument.create` in pdf-lib**

`PDFDocument.create()` starts a new document in pdf-lib, the MIT-licensed JavaScript PDF library. In the pdf skill reference of the research agent in Anthropic's claude-agent-sdk-demos repository, the from-scratch example imports `PDFDocument`, `rgb` and `StandardFonts`, and embeds Helvetica and Helvetica Bold with `embedFont`. It then adds a page with `addPage([595, 842])`, which is A4 size, and reads the width and height back from `page.getSize()`.

```javascript
import { PDFDocument, rgb, StandardFonts } from 'pdf-lib';

async function createPDF() {
    const pdfDoc = await PDFDocument.create();
    const helveticaFont = await pdfDoc.embedFont(StandardFonts.Helvetica);
    const helveticaBold = await pdfDoc.embedFont(StandardFonts.HelveticaBold);
    const page = pdfDoc.addPage([595, 842]); // A4 size
    const { width, height } = page.getSize();
}
```